If Claude Code's `claude_code.api_refusal` OpenTelemetry events show `has_category` as `true` but arrive without a `category` value, an environment variable may be missing. Certain sessions hold back the refusal category unless it is set, and on versions older than v2.1.341 that applies to all sessions. The variable is `OTEL_LOG_TOOL_DETAILS`, set to `1` before starting Claude Code:

```bash
export CLAUDE_CODE_ENABLE_TELEMETRY=1
export OTEL_LOGS_EXPORTER=otlp
export OTEL_LOG_TOOL_DETAILS=1
claude
```